**Our in-house team splits its time between vendor paper and acquisitions. Which Claude for Legal plugins cover those, and what does each one add?**

For vendor paper, install `commercial-legal`. It adds playbook-aware review of vendor agreements, NDAs and SaaS subscriptions, along with amendment tracing, a renewal register with cancel-by alerts, escalation routing and stakeholder summaries.

Acquisitions fall to `corporate-legal`. That plugin adds M&A diligence with tabular review and citation-per-cell, plus disclosure schedules, closing checklists, written consents and board minutes. It also includes an entity compliance tracker and post-close integration. Output from both plugins is a draft for attorney review.